Skills in Runway Agent are written by Runway's in-house Technical Artists, drawing on years of working with media models. Each skill captures the artists' best practices and quality bar for one specific type of output, so Claude knows what great work looks like and how to get there. A skill is tested against the artists' standards before it ships. When an artist improves a skill, every session that uses it improves too.